A backend developer is writing a script that clears folders from `~/.claude/`, and he has three candidates: `file-history/`, `tasks/`, and `backups/`. The names sound disposable, so he checks what Claude Code uses them for.

All three can be deleted manually, but each has a cost:

- `~/.claude/file-history/`: he loses checkpoint restore for past sessions. Any `.env` copies from removed worktrees go as well.
- `~/.claude/tasks/`: he loses his task lists, including any still in use.
- `~/.claude/backups/`: he loses the earlier copies he could restore `~/.claude.json` from.

The `tasks/` entry matters most if the script runs while work is under way, since current lists disappear along with old ones. He should also check whether he still needs an `.env` copy from a worktree he has removed before clearing `file-history/`.